Two colleagues run the same indexing job over their team's repositories. Dan finds it too slow, while Aisha worries about sending too many requests at once and reaching her account's API rate limit.

One argument serves both of them. In the Claude Cookbook contextual retrieval guide (Python, published September 13, 2024), ingestion means having Claude write a short context for each chunk before the chunk is embedded. It starts like this:

```python
with open("data/codebase_chunks.json") as f:
    transformed_dataset = json.load(f)

contextual_db = ContextualVectorDB("my_contextual_db")
contextual_db.load_data(transformed_dataset, parallel_threads=5)
```

`ContextualVectorDB` is the class defined in that guide, and `parallel_threads` sets how many chunks its thread pool contextualizes simultaneously. Dan should raise the value above 5 to finish faster. Aisha should lower it, since reducing the thread count is the adjustment the guide suggests when rate limits are a concern.